Audit logs, role-based access, custom data retention controls and the Compliance API are not part of Claude's Team plan. Team also goes without System for Cross-domain Identity Management (SCIM), domain capture, account migration using an organization's domains, inference hooks, Claude Security and the HIPAA-ready offering. The plan that has all of them is Claude Enterprise, and it makes no difference whether it is the self-serve or the sales-assisted version.